**Case study: benchmarking two Claude Enterprise organizations**

A parent company pulls January 2027 user activity and connector usage for two organizations from the Claude Enterprise Analytics API. North uses customer-managed encryption keys (CMEK), and South does not. Both use Claude Code and run Cowork sessions in the cloud, in Anthropic-managed environments. The draft benchmark ranks North far behind.

*Code output.* North shows zero for `lines_of_code` and `commit_count` in `claude_code_metrics.core_metrics`, and few pull requests. With CMEK, Anthropic omits some Claude Code and Cowork details to protect the organization's data. Those two fields can be zero, and `pull_request_count` can be below the real number. The analyst removes all three from the ranking, because they should not be used to measure North's use.

*Connector breadth.* The analyst picked January on purpose. For dates before December 14, 2026, `distinct_connectors_used_count` (in `cowork_metrics` and `chat_cowork_unified_metrics.sessions`) leaves out most cloud-session connector use, so a user can have calls and zero distinct connectors. Those dates are not restated, the count can rise on December 14 with no change in use, and totals across the date should not be compared.

January avoids that boundary but does not make North's figures reliable. Under CMEK, `distinct_connectors_used_count` can be low on any date, and so can each connector's `distinct_user_count` and `unclassified_call_count`.

*An open question about South.* Some other data-handling restrictions have the same effect on those three numbers. Before treating South as the baseline, the analyst asks the Anthropic account team whether one of them applies.